# How to Answer Programmatic Tool Calls in a Python Agent Loop

With programmatic tool calling (PTC) on the Claude API, code that Claude writes calls your tools from the code execution environment. Your application still executes them. These steps follow the Claude Cookbook PTC tutorial of November 24, 2025, which used the Anthropic Python SDK (0.72 or later) and `claude-sonnet-4-6`.

1. **Check the stop reason.** Calls made by Claude's code come back in a response whose stop reason is `tool_use`. Run the requested tools and reply with their output.
2. **Read each block separately.** Every call is an individual `tool_use` block with a unique ID starting with `toolu_`, a caller and a JSON input, for example `{"employee_id": "ENG007", "quarter": "Q3"}`.
3. **Inspect the caller.** A type of `code_execution_20250825` marks a programmatic call, and `direct` marks a call the model made itself. All eight `get_expenses` calls in the tutorial's run had the first type.
4. **Pair results by ID.** Those eight calls came in the order ENG007, ENG005, ENG008, ENG006, ENG003, ENG004, ENG002, ENG001, so position says nothing about the employee. Set `tool_use_id` on each result.
5. **Send one user message** that contains all the results.

In this shortened loop, `tool_functions` maps tool names to Python functions, and `messages` is the conversation list:

```python
tool_results = []
for block in response.content:
    if isinstance(block, BetaToolUseBlock):
        caller_type = block.caller["type"]
        if caller_type == "code_execution_20250825":
            print(f"[PTC] Tool called from code execution environment: {block.name}")
        elif caller_type == "direct":
            print(f"[Direct] Tool called by model: {block.name}")

        result = tool_functions[block.name](**block.input)
        content = json.dumps(result) if isinstance(result, (dict, list)) else str(result)
        tool_results.append(
            {"type": "tool_result", "tool_use_id": block.id, "content": content}
        )

messages.append({"role": "user", "content": tool_results})
```